**Reference: banned fields and their limits in the small-business plugin**

The personal-data file of Anthropic's small-business plugin (`small-business/shared/personal-data.md` in anthropics/knowledge-work-plugins) lists fields that are never reproduced in any output. Some entries come with a stated allowance and others come with none.

| Never reproduced | Allowance the file states |
|---|---|
| Social Security numbers, individual tax IDs, national ID numbers | A business EIN on a 1099 |
| Dates of birth | None |
| Home addresses of employees and contractors | A work location |
| Full card numbers, CVVs, expiry dates | The last four digits of the card |
| Full bank account and routing numbers | The last four digits or the bank name |
| Government ID and passport images or numbers, anything from an I-9 | None |

Several rows carry conditions that the table compresses. The file calls the business EIN on a 1099 "the one designed exception," so an individual's tax ID gains nothing from it. The address entry covers contractors as well as employees, and it concerns where they live; where they work is fine to state.

For cards, the file gives its reasoning: the last four digits identify a card, and nothing more is ever needed. The CVV and the expiry date are excluded along with the full number. The bank entry applies both to the business's own accounts and to the accounts of anyone the business pays, with the last four digits or the bank name as the limit.

The identity-document entry covers images as well as numbers, and for the I-9 it covers anything taken from the form.